**Questions and Answers: Context in Claude for Microsoft 365**

*Does Claude keep context when work moves between Microsoft apps?*
Yes. Claude for Microsoft 365, Anthropic's product for Excel, PowerPoint, Word, and Outlook, uses one conversation across all four apps. Anthropic illustrates this with a workflow that turns an email into a deliverable. The user triages email, opens the brief in Word, builds the model in Excel, makes the PowerPoint deck, and drafts the review invite, and the context travels from each step to the next.

*Can Claude read a file other than the one that is open?*
It can. A PDF or doc can be dropped into any sidebar, which is where the user talks with Claude in each app. Claude reads that document together with the open file.

*Is a dropped document limited to the app where it was added?*
No. Claude references it in the other apps as well.

*How does information from outside sources get into the conversation?*
Connectors handle this. They pull in context from outside sources, and the user reaches them directly from the sidebar.

*Do requests have to be typed?*
Typing is optional, because the sidebar supports dictation and the user can speak to Claude instead.